`AnthropicVertex` is the Anthropic SDK client used with Claude Models on Google Cloud (Google managed), where Google operates Claude within Agent Platform. Its language-specific names are listed here:

```text
C#:   AnthropicVertexClient
Go:   vertex.WithGoogleAuth()
Java: VertexBackend
PHP:  Anthropic\Vertex\Client
Ruby: Anthropic::VertexClient
```

`Vertex` appears in the client name of every SDK, and the Go SDK writes the word with lowercase letters only.